**Which Harmonic Tool Fits the Starting Point? A Decision Guide**

Harmonic's listing in the Claude marketplace names its tools individually. The guide below groups four families of them by what a user already has in hand.

**A description of the kind of company wanted.** Harmonic can find companies matching specific criteria expressed in natural language. The tool for this is `search_companies_natural_language`.

**A company name.** The tool named for this case is `typeahead_company_name`.

**A known company or person that needs more detail.** Enrichment comes as two tools: `enrich_company` for a company and `enrich_person` for a person.

**An identifier.** For companies the lookup tool is `get_companies_by_id`, and for people it is `get_persons_by_id`. The investor lookup follows a different naming pattern: `get_investor_by_canonical`.

**A search that has already been saved.** Harmonic gives access to saved searches, starting with `list_saved_searches`. Each record type then has two tools. Companies have `get_saved_search_companies_results` and `get_saved_search_companies_net_new`. People have `get_saved_search_people_results` and `get_saved_search_people_net_new`. Investors have `get_saved_search_investors_results` and `get_saved_search_investors_net_new`.

**A question about the team's network.** Harmonic also gives access to a team's network mapping. Three tools relate to it: `list_people_in_team_network` for people, `list_companies_in_team_network` for companies, and `get_company_user_connections`.

Investors appear in only two of these branches, the identifier lookup and the saved searches. Both `search_companies_natural_language` and `typeahead_company_name` are named for companies.